Dev tends bar in the evenings and uses Claude to work out rotas and cocktail costings. He already has the Yoti app on his phone. When he is asked to confirm his age for Claude, he would like to avoid digging out a document or taking a selfie.

Yoti's Digital ID app is one of the accepted age verification methods for Claude. Someone who already has the Yoti app can share a verified "over 18" attribute from it to confirm their age. Dev starts from the verification link in the notification email and shares that attribute from his app. Available options may vary, so this method might not be offered to him. The other accepted methods are facial age estimation and ID verification.